A criminal defense clinic student holds a draft report for the court that looks formal enough to file. She wonders what it should contain at the top and bottom, and whether she can trust the formatting.

Her draft came from `/legal-clinic:status court`, part of the `status` skill in the legal-clinic plugin of Anthropic's anthropics/claude-for-legal repository. The format follows local rules and has a caption, a signature block for the student attorney under the professor's supervision, and a certificate of service if filed. A banner marks it as an AI-assisted draft and states: "Court filings ALWAYS require professor review before filing". The draft closes with this note:

```markdown
[VERIFY: caption format, local status report requirements, service
requirements — per current [Court] rules]
```

She must check those three items against the court's current rules and get her professor's review before anything is filed.